**Q: Are there TypeScript types for the Task tools' inputs and outputs in the Claude Agent SDK, or do I write my own?**

The SDK provides them. Version 0.2.141 of the Claude Agent SDK for TypeScript exported an input type and an output type for each of the four Task tools (`TaskCreate`, `TaskGet`, `TaskUpdate`, `TaskList`) from `@anthropic-ai/claude-agent-sdk/sdk-tools`:

```ts
import type {
  TaskCreateInput, TaskCreateOutput,
  TaskGetInput, TaskGetOutput,
  TaskUpdateInput, TaskUpdateOutput,
  TaskListInput, TaskListOutput,
} from '@anthropic-ai/claude-agent-sdk/sdk-tools';
```

The same release included these eight types in the `ToolInputSchemas` and `ToolOutputSchemas` unions. Code that is typed against those unions therefore covers the Task tools as of 0.2.141.